**Direct connections from the sandbox virtual machine**

A firewall analyst at a manufacturer spots direct outbound connections from laptops running Claude Desktop on 3P. The proxy is pinned with `egressProxyUrl`, and `allowedEgressHosts` lists only a few hosts, so she suspects a typo in the configuration.

One source to consider is the sandbox virtual machine, where commands in tasks run. Its own update checks follow no proxy and connect directly. The pinned key (`egressProxyUrl` or `egressProxyPacUrl`) and the OS proxy settings don't route them, and `allowedEgressHosts` doesn't limit them either.

Editing the host list or the proxy key therefore won't change these checks. She records them as expected direct traffic and keeps them apart from two similar items: the sandbox download from `downloads.claude.ai`, which does go through the app's proxy, and commands in the sandboxed shell, to which `allowedEgressHosts` applies.